**Identifying fields in the Acknowledge Work response**

Acknowledge Work, the beta Claude API endpoint that confirms receipt of a work item in a self-hosted environment, returns a `BetaSelfHostedWork` object. Three of its fields say what the object is and where it belongs:

- `type` is always `"work"`.
- `id` is a string holding the work identifier, such as `work_...`.
- `environment_id` is a string naming the environment that the work belongs to, such as `env_...`.